The PHI checkbox, about protected health information, appears in the Claude Console for only some users of Enterprise Frontier Safeguards (EFS, beta) on Claude Models on Google Cloud (Anthropic managed). It applies to an organization that already has EFS access and holds both a Legacy Zero Data Retention (ZDR) arrangement and a Business Associate Agreement (BAA) with Anthropic. The checkbox is required, and it's shown each time EFS is turned on for a workspace.